**I expected both web tools to throw an error when they hit a host my environment doesn't permit, but search just seems to return less. Is that a bug in Claude Managed Agents?**

It is the intended behavior: the two tools react differently at runtime. This applies to Claude Managed Agents (beta header `managed-agents-2026-04-01`) in a cloud environment with `limited` networking, where the environment's `allowed_hosts` list also covers the web tools.

When `web_fetch` is called with a URL whose host matches nothing in `allowed_hosts`, it produces an error result with the code `url_not_allowed`. `web_search` filters instead: results from unmatched hosts are left out of what the agent receives. A narrow `allowed_hosts` can thus show up as explicit errors for fetch and as missing results for search.